A tester named Wen is probing a Model Context Protocol (MCP) server used by a theatre box office. She sends a request asking for diagnostics at a made-up level, "verbose", and the server carries on without complaint. She needs to know whether to file a bug.

Under MCP Logging in protocol version `2026-07-28`, a client sets the level with `io.modelcontextprotocol/logLevel` in the request's `_meta` metadata. The recognized values are `debug`, `info`, `notice`, `warning`, `error`, `critical`, `alert` and `emergency`. If the value is not one of them, the server SHOULD reject that request with a standard JSON-RPC error, `-32602` (Invalid params). Internal errors use a different code, `-32603` (Internal error).

Wen can report that "verbose" should have produced `-32602`. Logging itself is deprecated as of `2026-07-28`, and existing implementations SHOULD migrate to `stderr` (stdio transports) or OpenTelemetry.